**Checking or editing an organization's IP allowlist with Python**

To look at an organization's IP allowlist, a script sends a GET to /v1/organizations/ip_allowlist; to edit it, the script sends a POST to the identical path. Whichever request is made, the Anthropic Python SDK hands back a `BetaIPAllowlist`. The read needs no arguments and the edit takes keyword parameters. The beta methods for these two jobs are `client.beta.organization.ip_allowlist.retrieve()` and `client.beta.organization.ip_allowlist.update(**params)`.

```python
before = client.beta.organization.ip_allowlist.retrieve()       # GET
after = client.beta.organization.ip_allowlist.update(**params)  # POST
```